`start.sh` in each of the four poller demos under claude-quickstarts' self-hosted sandboxes (`docker/`, `docker-memory/`, `archil/` and `openshell/`) deliberately runs this line, and `openshell-policy/start.sh` does the same:

```
unset ANTHROPIC_API_KEY ANTHROPIC_AUTH_TOKEN
```

The sandbox host, which polls a self-hosted environment's work queue for managed-agent sessions, runs on the environment key alone. The repository's runbook warns against "fixing" the line.